Writing test cases for a travel company's iPhone app, a QA lead wants to know which kinds of messages from the embedded Zoom Virtual Agent the native code is supposed to listen for, so that none goes unchecked.

The integration model in the `virtual-agent/ios` skill, which belongs to the partner-built Zoom plugin in Anthropic's knowledge-work-plugins repository, gives three groups. The app registers message handlers, the native listeners for messages coming from the `WKWebView` page, for the exit, common and handoff flows. The skill's description also names `support_handoff` relay as one of the things it covers.

His test plan can have one section per flow: exit, common and handoff. A further check belongs on ordering, because the skill's hard guardrails require scripts and handlers to be registered before web interaction.